On day one of connecting a grocery delivery app's dispatch tools to Claude, the very first cluster install errors out. The developer wonders whether to patch the broken release or remove it.

For a Claude Enterprise MCP tunnel on Helm, the release history decides:

```bash
helm history mcp-tunnel -n mcp-tunnel
```

If the output shows only a failed revision 1, the first install failed. Remove the release:

```bash
helm uninstall mcp-tunnel -n mcp-tunnel
```

This command keeps the `mcp-tunnel` Secret, which must stay because it can hold a certificate authority (CA) already on the tunnel. Then install the chart again. In other cases, such as a failed upgrade, the release stays installed. Substitute your install name if it isn't `mcp-tunnel`, and note that research preview tunnels need release 3.0.0 or later.